When moving an existing Messages API request into bulk asynchronous processing, check whether it sets `max_tokens: 0`, `server_timeout_minutes`, `fallbacks`, `speed`, or `stream`, and whether it relies on async tools. None of those can be used in a batch. Nearly everything else carries over, most beta features among it, because the Message Batches API supports almost the full Messages API feature set.